**`web_search.user_location` in the `anthropic_beta_agent` data source**

`user_location` is described as the "Approximate user location for search result localization." It is an attribute of `tools.agent_toolset_20260401.configs.web_search` in `anthropic_beta_agent`, the data source for a Managed Agents agent in the public beta Anthropic Terraform provider. The block contains four fields, each a read-only String: `city`, `country`, `region` and `timezone`.

```
tools.agent_toolset_20260401.configs.web_search.user_location
  city      (String)
  country   (String)
  region    (String)
  timezone  (String)
```